While testing a fork of his company's Claude Code plugin, Olu left the original enabled as well, and both are named `my-plugin`. The automatic check he added to the fork never runs, although its configuration looks correct.

The shared name is the likely cause. That check is a hook, an action Claude Code runs automatically at a point in its lifecycle, and plugins keep their hooks in `hooks/hooks.json` at the plugin root. When two enabled plugins have the same name, only one of them registers its `hooks/hooks.json` hooks. The other plugin's hooks are left out.

Claude Code reports the situation with a note in `/plugin`, so that is where Olu should look first. Because the conflict arises only between enabled plugins that share a name, he can avoid it by keeping just one enabled or by changing the fork's `name` in `.claude-plugin/plugin.json`.